Configuring and customizing Salesforce so that a team moves faster is the builder use case named in one Claude marketplace entry. That entry, the Salesforce connector listing on claude.com, says builders can do this work through the Salesforce MCP Server, the same server it presents to knowledge workers for tasks such as summarizing cases.